The culprit turned out to be simple: a school bus routing assistant on `claude-sonnet-5-6` rebuilds its `system` prompt and `tools` list whenever a road closure comes in. That alters content ahead of existing thinking blocks, so they fail the prefix check and the Claude API answers that a block is "bound to a different conversation".

Knowing the cause leaves two things to do. First, stop making the change. As long as the code rewrites earlier content, brand-new conversations can run into the same 400 error. A road closure should be sent as an update at the end of the conversation instead.

Second, look after conversations already in progress. Each one should keep receiving the `system` and `tools` from its own last successful request, even if new conversations start with different ones. Together these steps make the assistant append-only, the long-term fix for this error.